Claude Platform on AWS is the Anthropic-operated way to reach Claude through an AWS account. For a team leaving Amazon Bedrock, it typically delivers new models and features on the same day as the first-party Claude API, although some feature limitations apply. It also opens up more Claude API beta features, which a request turns on through the `anthropic-beta` header. Amazon Bedrock, where AWS operates the inference stack, follows its own release schedule for feature availability.